Work that repeats on a timetable can be handled within the Claude Managed Agents beta by giving an agent a cron schedule. The feature to reach for is scheduled deployments. Its executions are tracked as deployment runs, a deployment can be paused or can auto-pause, and spending can be limited through deployment budgets, the counterpart of the budget set on an individual session.